Rescoring competitors every Monday at 10am can run on a schedule in Claude Cowork: Claude checks the teardown folder for new screenshots, re-runs the team's custom `/heuristic-audit` skill, updates the scorecard and flags any heuristic where a competitor overtook the team. Claude can reach a folder on the user's computer during such a run only if the machine is on and awake and the Claude desktop app is open. The feature is a scheduled task, set up through Scheduled in the sidebar or by asking Claude.